A token exchange in Workload Identity Federation trades a SPIFFE workload's JWT-SVID (its signed identity token) for an Anthropic access token used with the Claude API. The Anthropic SDK gets a current JWT-SVID for each exchange. In file mode, it rereads the path in `ANTHROPIC_IDENTITY_TOKEN_FILE` on every exchange and so picks up the SVID that spiffe-helper rotated in most recently. In token provider mode, it invokes the provider ahead of every exchange, so the workload presents an SVID that has not expired.